**Worked example: planning a cited support assistant for a PHP and C# company**

It is mid-September 2025. A software company has a PHP help center and a C# back office, and it wants Claude to answer customer questions from its own articles with citations.

*SDKs.* The help center team picks the PHP SDK, which Anthropic launched in beta on August 27, 2025 and hosts on GitHub at `anthropics/anthropic-sdk-php`. The back office team picks the C# SDK at `anthropics/anthropic-sdk-csharp`, launched in beta on September 8, 2025. The plan records that both were beta releases.

*Citations from article search.* The first draft had the search tool wrap each hit in a document workaround. The team replaces that with search result content blocks, a Claude API feature for retrieval-augmented generation (RAG) applications. The tool returns results with proper source attribution, Claude cites them automatically, and the quality of the citations matches that of web search.

*Citations from whole manuals.* A second tool, run by the C# application, returns a product manual. Citable documents have been supported in client-side tool results since September 3, 2025, so the manual can be returned in that form.

*Cost oversight.* An administrator schedules a job against the Usage and Cost API to follow the organization's usage and cost data. That API was released on August 18, 2025, the day the Admin API also added its endpoint for organization information.